The `edgartools-sec-data` skill, used by agents in the Research Desk workshop in anthropics/cwc-workshops, sets a reporting rule for revenue taken from SEC filings. Segment and geography revenue is to be reported alongside the consolidated figure. Two things must be called out: any region or segment that moved more than about 20% year over year, and any customer-concentration disclosure, which filings usually phrase as "one customer accounted for X% of revenue".